**After a refusal I soften the user's wording and remove a tool before trying another model. Is the token still good?**

No, both edits break the match. Fallback credit, a beta on the Claude Messages API (`fallback-credit-2026-07-01`), expects the retry to repeat three things exactly as the refused request had them: the prompt, the tools, and the thinking blocks. Rephrasing the message alters the prompt, and dropping a tool alters the tools. A token that fails returns a 400 error by default.

The dependable pattern is to keep the original request objects and resend them to a permitted fallback model within 5 minutes, with `fallback_credit_token` added. When the refusal's `fallback_has_prefill_claim` is `true`, you may also append the refused `content` as one final assistant message so that the second model continues the answer.